Elena writes a newsletter about Python tools. She spots an outside developer's name in the repository of the Anthropic SDK for Python and drafts a sentence saying that this developer backs the SDK. Before publishing, she checks whether that is accurate.

The credit does not support her sentence. The name is Karen Petrosyan, the copyright holder of httpx-aiohttp, a library that the SDK vendors by keeping a copy of its code in `src/anthropic/_vendor/httpx_aiohttp/`. The `NOTICE.md` in that directory states: "Attribution here records provenance only. Nothing in this SDK is endorsed or promoted by the authors of httpx-aiohttp."

Provenance means where the code came from. Elena can accurately write that the SDK includes a copy of httpx-aiohttp 0.2.0 under the BSD-3-Clause license, and she removes the claim that its authors endorse or promote the SDK.